A sales lead signed into his one Outreach account through Zapier, yet calls keep failing with this message:

```
No default connection is set for Outreach, which is required before running
its actions.
```

Anthropic's build-connector skill (small-business plugin) explains that Zapier requires a default connection for an app before any of its actions can run, even when only one connection exists. The skill says this is by design: Zapier makes the owner choose consciously instead of picking an account silently when several exist.

The fix takes two calls. Claude calls `list_zapier_connections` to find the new `connection_id`, then calls `manage_zapier_connections` again with that value as `default_connection_id`. The skill notes that the error itself names the fix and should be followed, not treated as a dead end.